A freelance web developer on the Max plan wanted Claude Code to respond when a connected server reported something new, and he needed the exact steps to switch that on.

What he was looking for is the MCP events beta, in which Claude Code subscribes to events from Model Context Protocol (MCP) servers that offer them. As announced on December 15, 2026, trying it takes three things. The version of Claude Code must be v2.1.345 or later. It must be started in a local terminal. And it must be started with this environment variable:

```
CLAUDE_CODE_EXPERIMENTAL_MCP_EVENTS=1
```

The variable is how a user opts in, since the beta is opt-in on the Pro, Max and Ultra plans. If his installed copy is older than v2.1.345, he has to move to that version or a later one first.